**Q: Does Claude read all of mcp-builder's reference documents up front before it writes anything?**

No. Anthropic's mcp-builder skill, which guides the building of MCP (Model Context Protocol) servers, says to load its resources as needed during development, and it assigns each group a stage:

- **Load first**: core MCP documentation, namely the protocol sitemap at `https://modelcontextprotocol.io/sitemap.xml` and the MCP Best Practices guide
- **During Phase 1/2** (Deep Research and Planning, then Implementation): SDK documentation
- **During Phase 2** (Implementation): the language-specific implementation guides for Python and TypeScript
- **During Phase 4** (Create Evaluations): the Evaluation Guide

Only the core MCP documentation is marked to be loaded first.